**Possible results of the altered-system-prompt test on Claude Fable 5.1, and what each means?**

The test changes `system` in a conversation holding Claude Fable 5.1 thinking, so the block should fail the Claude API's prefix check, then resends it to that model with the `thinking-binding-controls-2026-08-01` beta header and `prefix_mismatch_behavior` unset. Expect one of three responses:

- **400 error containing `bound to a different conversation`:** this request got the error case.
- **200 with `thinking_mismatch_allowed` entries in `input_transformations`:** this request got the no-error case, and each entry names a failing block that reached Claude.
- **200 with an empty `input_transformations` array:** no block failed, so you've learned nothing. Confirm that the conversation really includes a thinking block from Claude Fable 5.1.

Whichever of the first two you see applies to that one request alone.